A rules-lookup bot for board game cafés calls Claude Models on Google Cloud (Google managed) from Python. To record which café asked, the developer wrote a wrapper that injects a customer ID field into the JSON payload.

The wrapper targets the wrong place. A user profile ID attributes a request to an end customer, and this platform expects it in a header, not in the request body:

```
anthropic-user-profile-id: uprof_011CZkZCu8hGbp5mYRQgUmz9
```

No hand-written header code is needed either. Upgrade to the latest version of the SDK client for Claude Models on Google Cloud (Google managed), created with `AnthropicVertex`, and pass the café's ID in its user profile argument. The client sends the header.

A successful response on this platform doesn't confirm that the ID matches one of your user profiles, so send only IDs that you created, from projects that you linked.